The Zoom Plugin in the anthropics/knowledge-work-plugins GitHub repository helps developers build focused Zoom implementations. Six areas are named for this work: meetings, bots, chat, phone, contact center and virtual agent workflows. Building these implementations is listed in the plugin's `AGENTS.md` as one of its primary capabilities, next to planning and debugging Zoom integrations.